One hour of accepted lifetime is too little for tokens that Azure issues to managed identities, since those can live up to 24 hours. An Anthropic federation issuer, the record that registers a Microsoft Entra tenant for Workload Identity Federation, allows only that one hour by default. Left unchanged, it turns such tokens away at `POST /v1/oauth/token`. Raising `max_jwt_lifetime_seconds` on the issuer to `86400` fixes the exchange, though it lengthens the time in which a leaked Entra token can be traded. Until then, the workload sees an opaque `401` `authentication_error` whose message is `Authentication failed`.